Spending caps for the editors at a film post-production house live in a spreadsheet, and pleas for more Claude usage arrive by hallway conversation. The developer asked to fix this wants software that can cap one person, explain where everyone's current cap comes from, and clear the queue of requests.

Because the company is a Claude Enterprise organization, the Spend Limits API covers all three jobs. It sets a spend limit on each member, shows where each member's limit is inherited from, and lets an admin review or act on members' requests for a higher limit.

The organization type decides whether this works at all. The Spend Limits API is available to Claude Enterprise organizations only. A Claude Platform (Claude Console) organization cannot use it, so a sister company running on Claude Console could not reuse the tool.